**Q: Required fields for the Slack and email mock schemas in launch-your-agent?**

Anthropic's launch-your-agent skill for Claude Managed Agents includes template schemas for mocking connectors that aren't wired yet. The `slack.post_message` template requires `channel` and `text`, and `thread_ts` is optional:

```jsonc
// slack.post_message
{"type":"object","required":["channel","text"],"properties":{
  "channel":{"type":"string","description":"Channel name or ID"},
  "text":{"type":"string","description":"Message body (markdown)"},
  "thread_ts":{"type":"string","description":"Optional thread to reply in"}}}
```

One template covers both `email.create_draft` and `email.send`. It requires `to`, `subject` and `body_markdown`. The `cc` and `attachments` fields are optional, and attachments are given as paths under `/mnt/session/outputs/`. The `to`, `cc` and `attachments` fields are all arrays of strings.